"Claude in Academy", the organization setting that gives members Claude-powered features on Anthropic's learning site Claude Academy, carries no separate charge. It does affect usage, though: each question a member asks Claude in Academy counts toward that member's normal Claude usage, exactly as a chat message does. For organizations that have usage credits turned on, the monthly spend limits they already have in place apply.